**Q: About half our staff use Macs and the rest use Windows. Can a single Box entry for Claude Desktop list the secret script location for both?**

No. A managed MCP server entry in the Enterprise Admin Console holds only one path for the client secret helper script, the script on each device that prints the Box client secret. A mixed fleet running Claude Desktop on third-party inference therefore needs one Box entry per operating system.

Name them, for example, `Box-macOS` and `Box-Windows`. The first points to the Mac script, such as `/opt/corp/bin/box-mcp-secret`, and the second to the Windows script, such as `C:\Program Files\Corp\box-mcp-secret.cmd`. After adding both, use per-group permission policies so that Mac users get the macOS entry and Windows users get the Windows entry.